**Q: I'm fairly new to Claude and I've only ever linked one app. Do people actually use several at once, or would I need a separate chat for each?**

Separate chats aren't needed. Anthropic reported on April 23, 2026 that people often connect multiple apps and use them together in a single conversation with Claude. These links to outside apps are called connectors. Anthropic illustrated the pattern with a product manager who pulls a query from Amplitude, turns it into a Canva deck, and then drops the link into Asana for the team. All three steps in that example happen without leaving the conversation.